**Reconciling spend after a Claude evaluation batch**

Suppose a team runs thousands of test cases through the Claude Message Batches API and wants to know which ones to leave out of its cost estimate. Three groups cost nothing: requests that hit an error, requests stopped by the user's cancellation before reaching the model, and requests still unsent when the batch hit its 24-hour expiration. After the batch ends, those appear with the result types `errored`, `canceled` and `expired`. The fourth type, for requests that worked and include a message, is `succeeded`.